**Our skills sit in GitHub next to our code. We use Claude Managed Agents on the Claude API today and plan to add Amazon Bedrock. Will the same loading approach carry over?**

It won't carry over to Bedrock. Claude Managed Agents (beta) generally delivers skills in two ways: attached through the agent's `skills` array, or loaded from a GitHub repository mounted on the session. The repository route suits your current setup, provided sessions run in cloud sandboxes, since self-hosted sandboxes don't support GitHub repository resources. Mount only repositories you trust, because their skills are agent instructions that load without a review step.

Amazon Bedrock follows a different model. Agents there get skills from folders, with no Skills API and no GitHub repository involved, so plan a folder-based setup for that platform.